**Is my `top_p` value out of range?** First week with Claude. I followed an older tutorial, installed the `anthropic` Python SDK 1.x, and `client.messages.parse(..., top_p=0.9)` throws a `TypeError`. I tried other numbers with no luck.

No number will work, because the value is not what Python is complaining about. In 1.x the sampling arguments `temperature`, `top_p` and `top_k` were taken out of the method signatures, so passing one by name raises `TypeError`. The tutorial was written for 0.x, where these keywords existed.

The removal covers `messages.create()`, `messages.stream()` and `messages.parse()`, the same three methods under `beta.messages`, and `beta.messages.tool_runner()`. Unless your code really depends on the setting, drop the argument and the call no longer raises this error.